**A working status line script that Claude Code ignores**

Your own `statusLine` entry can be ignored by Claude Code even though the script is fine. In one such state, only a `statusLine` defined in managed settings is run, and the bar at the bottom of the interface is disabled when managed settings define none. The trigger is `disableAllHooks` being `true` outside managed settings once settings precedence has been applied. Find the file that sets it, then either delete the setting or change its value there:

```json
{"disableAllHooks": false}
```